**Q: We've been on Claude Opus 4.7 for a while. Would moving to Opus 4.8 get us more recent training data?**

It would not change the date. Claude Opus 4.8 and Claude Opus 4.7 were both trained on data up until January 2026, so their knowledge cutoff, the point up to which a model's training data runs, is identical. Either model may be unaware of events or information from after January 2026 and may not answer accurately about them. If a later cutoff is what you are after, these Opus models have one: Claude Opus 5 was trained on data up until May 2026, Claude Opus 5.5 up until June 2026, and Claude Opus 5.6 up until October 2026.